Posting to social media on a consistent basis and gaining better insights into content are the two aims of the audience that one Claude Marketplace plugin describes as its own. That audience consists of marketing teams, creators and small businesses. The plugin is Buffer, and the description comes from its own listing, which reads: "Built for small businesses, creators and marketing teams who want to post to social consistently and get better insights into their content."